Port 8443 was free, so that is where a developer at a podcast network put the service that approves staff prompts to Claude. For a quick trial, she plans to expose it with ngrok.

Neither choice works with Inference hooks, the Claude Enterprise feature that holds prompts and tool calls until an organization's AI security server allows or denies them. The server's endpoint has to meet four requirements:

- It uses an `https://` URL.
- It listens on port 443.
- Its host is publicly routable.
- It can be reached without redirects.

Reverse-tunnel hosts, meaning ngrok and similar tunnel services, are unsupported because Anthropic's network policy blocks them, and that rules them out for testing too. She should deploy the service on a domain that the podcast network controls, serve it on port 443, and test against that URL.